**Q: Who owns the retry when Claude stops with `schema_enforcement_failed`, me or the client library? My request uses server tools.**

You own it. At this stop reason, which models later than Claude 5.5 can return when a structured outputs response doesn't match the schema, the Claude SDK does not retry. Your application has to discard the response and send the request again itself. There's no need to repair the request before that first resend, because it is valid and can succeed on another attempt. The server tools are the part to plan for: they might have run already during the failed attempt, and they can run again on the resend. If the request is on a message thread, resend it in a new create request.